A bench scientist, a computational scientist and a clinical scientist all fit the intended audience of one Claude Academy course, as long as they work in the life sciences. Prior experience with AI is not a requirement for any of them. The course built for these working scientists is AI Fluency for Scientists, which carries a beta label.